# The `gen_ai.*` and `anthropic.` attribute prefixes

`gen_ai.*` attributes on Claude API and Anthropic SDK spans come from the OpenTelemetry semantic conventions for generative AI, and they are used wherever a convention exists. Attributes specific to Anthropic start with `anthropic.` instead. The spans follow the conventions as of commit `e57c543b` in the `open-telemetry/semantic-conventions-genai` repository, dated September 24, 2026. Those conventions are still in development.